**Q: So the gap inventory in the Claude Code Migration Kit is a design document that implementers read through before they start, right?**

No. Anthropic's Claude Code Migration Kit describes the gap inventory as "one flat table the implementers will grep before translating a file, not a document anyone reads top to bottom." It captures whatever the target language demands that the source language left in developers' heads. The table has one row per site where that gap appears, and each row gives seven things: the file, the symbol, the source construct, the classification, the answer (meaning the target translation), the evidence and the status. An implementer searches the table before translating a file.